Before adding any plugin that talks to a cloud service, Dmitri, who looks after his team's developer tooling, likes to know what it sends out. The Opsera DevSecOps plugin, listed in the Claude plugin marketplace, connects to Opsera's cloud platform via MCP (Model Context Protocol), so his question applies. The plugin's listing answers it in one sentence: "No source code is transmitted — only anonymous usage metadata is reported to the Opsera analytics dashboard." Two claims are made there. The code itself is not transmitted, and what does get reported is anonymous metadata about usage, which goes to Opsera's analytics dashboard. Dmitri records both points in his notes as statements made by the plugin's listing.